**Why the first upload to an integration fails in a no-prompt mode**

Zainab, a QA tester, runs Claude Code in the `dontAsk` permission mode. She asks it to send a screenshot from her computer to a bug tracker she recently added on claude.ai, and the transfer fails.

The tracker is a claude.ai connector (an MCP server connected through claude.ai), and the request uses file transfers, a beta feature. Claude Code shows a permission prompt before the first file transfer from a computer to each connector, and it does so even in auto or `bypassPermissions` mode. In `dontAsk` mode, that first transfer fails.

Zainab should switch to another permission mode, repeat the request and approve the prompt. She will meet it once more for each further connector she sends a file to. Google Drive, Gmail and Microsoft 365 are excluded from this first-transfer prompt.